Packaging for a new line of bicycle helmets is due at the printer next week, and the brand manager wants to know whether a few close names that turned up in a search should stop the job. The company's IP paralegal had run `/ip-legal:clearance`, a trademark first-pass skill in the ip-legal plugin of Anthropic's claude-for-legal repository, against the connected search tools. When the skill finds similar marks in the databases searched, it states that attorney review is required before adopting, filing or marketing the mark. It adds that the next step is often a full professional search, whose purpose is to find everything the triage missed. The skill produces a flag list rather than a clearance opinion, so the paralegal's answer to the brand manager is that an attorney reviews the similar marks before the helmets are marketed under that name.